An application that needs its AI calls and its general workloads observed at production grade has a matching partner for Claude traces in Pydantic Logfire. When the priority is finding faults in code or working out why an agent misbehaves, Sentry is the partner described for that job. Either can be the destination for OpenTelemetry traces from the Claude API and the Anthropic SDK, as can any other platform accepting the OpenTelemetry Protocol (OTLP).